**Can I block desktop extensions in Claude Desktop? And what happens to ones people have already installed?**

Yes, set `isDesktopExtensionEnabled` to `false` in the Claude Desktop policy, the settings your device management tool delivers as a macOS configuration profile or Windows registry values. Installed desktop extensions stop loading, and members can't install new ones. On Windows, the value looks like this:

```reg
[HKEY_LOCAL_MACHINE\SOFTWARE\Policies\Claude]
"isDesktopExtensionEnabled"="false"
```

This key is one of four in Anthropic's sample policy for Cowork (local mode), meaning local Cowork sessions in Claude Desktop, under the HIPAA configuration on Claude Enterprise. Claude Desktop applies it at startup, so quit and reopen the app on a managed computer before you look for the change.